With an empty monorepo scaffolded, a TypeScript developer asks what the first real code should be. In the Canopy build plan from Anthropic's archived riv2025-long-horizon-coding-agent-demo repository, the answer is Phase 1, the Shared Contract, with no other code before it, since frontend and backend both depend on it. It writes Zod validation schemas in `shared/src/schemas/` for common, project, issue, sprint, board, comment and search, with an `index.ts` re-exporting them. Types go in `shared/src/types.ts`, derived with `z.infer<>` and never written manually. The route map goes in `shared/src/endpoints.ts`, and `shared/src/index.ts` re-exports schemas, types and endpoints. The phase is verified with:

```bash
cd shared && npx tsc --noEmit
```

Once that passes, the commit message is "feat: add shared API contract with Zod schemas".